**Beginner question: if I subscribe to the `agent.*` webhooks, do I see what my agent is doing inside a session?**

No. In Claude Managed Agents (beta), the agent webhooks follow the lifecycle of the agent resources in your workspace. They are distinct from the agent events delivered on a session's event stream. There are four:

- `agent.created`: an agent was created.
- `agent.updated`: a new version of the agent was published. An update that creates no new version doesn't trigger it.
- `agent.archived`: an agent was archived.
- `agent.deleted`: an agent was permanently deleted, so treat the event as final; nothing is left to fetch.

For live activity during a session, read the session's SSE event stream.